A 400 `invalid_request_error` is the response the Claude API gives for a group of mistakes with thinking, Claude's reasoning before an answer. The block-related ones are modified thinking blocks, an invalid or missing signature, a thinking block in a `user` message, `cache_control` on a thinking block, and a request that ends with thinking. The setting-related ones are adaptive thinking on a model that lacks it, `budget_tokens` with adaptive thinking, and a `display` value that isn't accepted.